**Isn't Recruiter BFF just a tool that scores job postings?**

No, scoring is only one part of what the Recruiter BFF (RBFF) plugin offers. Its listing in the Claude marketplace says that once you land an interview, RBFF builds an interview guide from your own background, and that a story bank keeps your best answers. The listing adds that the plugin finds fresh roles, tracks the applications you submit, and helps with your resume and your LinkedIn. By the listing's account, then, the plugin covers the stages of finding a role, applying for it and preparing to interview.